**A server that starts in one folder and reads another**

Tunde is building a plugin for the Claude plugin directory whose Python MCP server counts to-do comments in the user's code. He planned to let the server start wherever the user happens to be working, so that it would see their files.

The lockfile form for Python servers, available to organizations with Verified status, works differently. Its `uv run` arguments include `--directory ${CLAUDE_PLUGIN_ROOT}`, where `${CLAUDE_PLUGIN_ROOT}` is the plugin's installation directory as set by Claude Code. That option starts the server in the plugin folder, so `uv` doesn't pick up a Python interpreter or a file from the folder the user has open.

Tunde keeps the option. To locate the user's project, his server reads the `CLAUDE_PROJECT_DIR` environment variable, which Claude Code sets for the server:

```python
import os

project = os.environ["CLAUDE_PROJECT_DIR"]
```